After pointing his support-ticket classifier at Claude Opus 5.5, a backend developer named Kofi saw his Claude API calls return errors. His code had two paths: one switched reasoning off for simple tickets, and the other capped reasoning at a fixed number of tokens.

Both paths are rejected by the new model. On Claude Fable 5.2, Opus 5.5 and Fable 5.1, thinking, where Claude reasons through a problem before responding, is always on at every effort level, including on the Claude API. These models return an error for requests that set thinking to `disabled` or that set a manual thinking budget with `budget_tokens`. The supported approach is to use adaptive thinking and set the effort level instead. Kofi removes both old settings, switches to adaptive thinking, and varies the effort level between simple and difficult tickets.